**Retrieve remote session messages (Claude Compliance API)**

"Retrieve remote session messages" returns the transcript of one remote session, meaning a Cowork session that runs in an Anthropic-managed cloud environment. The transcript contains user prompts, assistant responses, and tool calls with their results. Thinking blocks and images are not included.

```
GET /v1/compliance/apps/sessions/remote/{claude_remote_session_id}/messages
```

The session is chosen with the `claude_remote_session_id` path parameter of this Claude Compliance API endpoint.